**Reading the morning report, how can I tell whether a technician ever checked the proposed cause?**

Check the `technician_step` value, which the breakdown-to-next-report skill in Claude for Manufacturing puts on the record. It is `confirmed` when the technician came back with a confirmed or corrected cause, and `pending` while the chain is waiting. It is `skipped` when the record was folded in with no technician step, as in a test, a demo, or a request to "put it in the report now". The output states the value in one line, and the report shows it beside the cause. The skill's reason is that "cause proposed, technician step skipped" reads differently from "cause proposed, technician still working".